**Full list of platforms with fine-grained tool streaming? Exact names, please.**

There are seven, each offering it through the Messages API:

1. Claude API
2. Amazon Bedrock
3. Amazon Bedrock (bedrock-runtime)
4. Claude Platform on AWS
5. Claude Models on Google Cloud (Anthropic managed)
6. Claude Models on Google Cloud (Google managed)
7. Microsoft Foundry

The two Bedrock names are distinct entries, and so are the two Google Cloud names. All seven show the status Available for all models. The feature itself sends a tool's input to the client as Claude produces it, with no server-side buffering or JSON validation, and you request it by setting `eager_input_streaming` to `true` on a user-defined tool in a streaming request.